"How do I get this schedule to the parents, and can they change it once they have it?" A volunteer coach has the season's practice times in a Claude Doc and wants every family to see them, while the dates stay as she wrote them.

Anthropic's Claude changelog entry of Dec 14, 2026 gives three steps for sharing a Claude Doc by link. She opens the doc, clicks Share, and chooses Anyone with the link. Her second question has a short answer: people who open a doc from the link can only view it, so the parents can read the schedule and cannot edit it. The same entry says most new Claude Docs shared this way open for people without a Claude account, which helps families that have never signed up.